The plant manager at a furniture manufacturer has an agreed AI strategy and governance in place. Twenty staff suggestions for trial projects now sit in her inbox, and she can fund only a few. How should she think about this stage?

This is the second step of the approach in Anthropic's Enterprise AI Transformation Guide, named "Launch a pilot." It comes after "Lay the foundation" and before "Scale impact." In this step, enterprises launch carefully selected pilots, meaning trial projects, that demonstrate value quickly while building expertise.

That description gives her two things to look for in each suggestion. One is whether the trial can show its value soon. The other is whether running it will build expertise in the organization. The selection matters for what follows, since in Anthropic's third step it is the successful pilots that scale across the business.